Restricted changes apply to some organizations that use Claude Tag, and one effect is that they can't add GitHub repositories to a Bundle, the object that grants Claude repository access in Slack. Organizations that store data outside the US are included in this group. Replacing an `owner/*` entry with the individual repositories to keep counts as adding them, so these organizations can't do that either. The Claude Tag API is in beta, for Claude Enterprise organizations only.